**Q: How is one department's AI pilot supposed to lead anywhere else in the company?**

A: Through other teams seeing it and imagining their own uses. Anthropic's Enterprise AI Transformation Guide recommends designing pilots that reveal possibilities beyond their immediate scope. It gives two illustrations. When legal teams see marketing's success with content generation, they begin imagining contract automation applications. When engineering demonstrates faster code review, finance envisions automated report generation. The guide calls this "cross-pollination of ideas" and says it drives organic expansion beyond the initial implementation plans.